Zendesk is a large North American software company that provides AI for customer and employee service. It built a way for its customers to create their own AI agents, called custom agents, for the parts of their service work that are specific to their business. The agents run on Claude. According to Anthropic's Zendesk case study, they went from zero to 1 million executions in the first seven weeks of early access.